**We're trying to work out where an agent would be worth it for us. Which kinds of work are the best fit?**

Anthropic's guide "Building Effective AI Agents" says agents are particularly valuable for scaling complex operations whose exact steps can't be predetermined. It offers four examples: incident response, data analysis, customer onboarding flows, and development workflows. The last comes with a condition, namely workflows where automated testing creates feedback loops for iterative problem-solving. The guide ties this fit to how agents operate, since they keep dynamic control over their decisions and adapt to environmental feedback and intermediate results instead of following predefined code paths.